A new systems engineer at a publishing house is writing the internal handbook for Claude Desktop, which the company runs on third-party inference. She reaches the chapter on Outlook and SharePoint access and cannot say where a user's Microsoft sign-in tokens are handled.

The answer depends on which Microsoft 365 connector the company registered. The remote connector, which Anthropic hosts, uses an on-behalf-of token exchange that takes place in Anthropic's infrastructure. The local connector, which is built into the desktop app, acquires tokens on the user's device and stores them there.

Her first step is to ask which connector is deployed. For a remote deployment, the handbook describes a server-side exchange at Anthropic. For a local deployment, it describes tokens acquired and stored on each employee's device, with none passing through Anthropic's infrastructure.